A community sports league uses Claude to build its season fixture list. Every draft can be tested against hard rules: no team plays twice in a day, and no pitch is double-booked. The developer has an eval and a goal of lower cost, and she asks whether a second model could earn its keep here.

Her task is one of the few where the question deserves a test. In an eval-driven cost-reduction search, arrangements of several models (multi-model topologies) usually lose to one strong model at the right effort. A task with a visible, checkable artifact is a documented exception, because verification transfers between models and capability does not.

The exception earns a task-shape preflight, a check of whether the task suits a team, and does not guarantee adoption. Her candidate still has to beat the model×effort frontier, the best results that single models reached across effort levels.